**Deleting a skill with a gcloud access token**

When the credential is an access token from gcloud, a skill is removed by placing that token in the `Authorization` header and writing the project and workspace IDs into the URL path:

```bash
curl https://claude.googleapis.com/v1/projects/$ANTHROPIC_GOOGLE_CLOUD_PROJECT/locations/global/workspaces/$ANTHROPIC_GOOGLE_CLOUD_WORKSPACE_ID/invoke/v1/skills/$SKILL_ID -X DELETE \
    -H 'anthropic-version: 2026-10-21' \
    -H "Authorization: Bearer $(gcloud auth application-default print-access-token)"
```

The variables `$ANTHROPIC_GOOGLE_CLOUD_PROJECT` and `$ANTHROPIC_GOOGLE_CLOUD_WORKSPACE_ID` hold those IDs, and `$SKILL_ID` names the skill. The command is the Google Cloud (Anthropic managed) version of Claude's beta Delete Skill endpoint.